Your self-hosted Claude Managed Agents upgrade stopped with an error, and going back to the previous release looks tempting. Hold off, because you may be able to finish the upgrade once you troubleshoot it. Returning to the old release is the right move when the upgrade leaves you with a problem that resists fixing, and that return is what a rollback is.